**Streaming Claude over raw HTTP: how do I learn why it finished and how many tokens it wrote?**

Read the `message_delta` event. In a Claude Messages API Server-Sent Events (SSE) stream, it carries the stop reason under `delta.stop_reason` and the output token count under `usage.output_tokens`. The last two events of a stream look like this:

```
event: message_delta
data: {"type":"message_delta","delta":{"stop_reason":"end_turn"},"usage":{"output_tokens":12}}

event: message_stop
data: {"type":"message_stop"}
```

In this example the stop reason is `end_turn` and the output came to 12 tokens. The stream then ends with `{"type":"message_stop"}`, which holds only its type, so save both values when `message_delta` arrives.